# Pairing session notes: debugging a Claude Sonnet 5.5 executor

Two engineers worked through 400 errors in an agent on the Claude API. Claude Sonnet 5.5 served as the executor, the model running the request, and an advisor tool named a second model in its `model` field.

**Mira:** My first attempt to cut the reasoning was `thinking: {type: "disabled"}`, and it bounced.

**Tomas:** Claude Sonnet 5.5 turns thinking off with `{type: "between_tools"}`. You could also leave thinking on and lower the effort. With `between_tools` it doesn't think before responding, though its short notes between tool calls come back as thinking blocks.

**Mira:** I changed the type, and this still fails:

```json
{"model": "claude-sonnet-5-5",
 "thinking": {"type": "between_tools"},
 "output_config": {"effort": "max"}}
```

**Tomas:** Effort `xhigh` and `max` are refused with that type. Go to `high` or below, or enable thinking. Keep `display`, `budget_tokens` and `block_binding` out of the object, don't change effort per message, and don't reuse the type elsewhere, since every other model rejects it.

**Mira:** The advisor is Claude Opus 4.8.

**Tomas:** That's another 400. With this executor, Claude Opus 4.8, Claude Opus 4.7, Claude Opus 4.6, Claude Sonnet 5 and Sonnet 4.6 are all refused as the advisor `model`.

**Mira:** We also rewrite old messages between turns.

**Tomas:** Then the history-editing check matters. It fails when the system prompt, tool list or an earlier message changed after a thinking block was produced, and it covers Claude Sonnet 5.5 thinking blocks. With `prefix_mismatch_behavior` unset, a failing request might or might not get the 400, so a clean test run proves little. That setting lives under `block_binding`, which this model accepts only with thinking on.